"Is this a fake `httpx`?" a colleague writes beside one new line in the lockfile of a bike-share repair-ticket triager. The name `httpx2` looks like a typosquat, a malicious package named to resemble a popular one.

The worry is a false alarm. `httpx2` is the HTTP dependency of the `anthropic` Python SDK itself: version 1.x of the SDK moved to it from `httpx`. It is the maintained fork of `httpx` by that library's original author, published by Pydantic at `github.com/pydantic/httpx2`, and its version line is 2.x.

Reviewers and supply-chain scanners tend to flag unfamiliar names like this one, so a change that introduces the package benefits from a provenance line:

```text
httpx2: HTTP dependency of the anthropic SDK; maintained httpx fork by its original author, published by Pydantic (github.com/pydantic/httpx2), 2.x.
```